**Adding a new version to an existing skill**

A developer who has changed a skill's files and wants the Claude API to hold them as a new version sends those files to the skill's versions path. The HTTP method is `POST`, the skill's ID goes into the URL, and the files travel in the request body. This operation is named Create Skill Version, and its route is `/v1/skills/{skill_id}/versions`.